**A tidy activity line for a podcast editor**

Producers use an assistant on Claude Sonnet 5.5 to search transcripts and pull clips. The developer tried `display: "summarized"` to feed a small activity line, but couldn't tell status notes from reasoning.

Progress updates show the short notes that Claude writes between tool calls while its reasoning stays hidden. With `display: "updates"` and the `thinking-display-updates-2026-08-18` beta, every `thinking` block that has text is an update:

```json
{
  "content": [
    { "type": "thinking", "thinking": "", "signature": "EqMBCkYICxIM..." },
    {
      "type": "thinking",
      "thinking": "The guest mentions the tour twice. Opening episode 12 for timestamps.",
      "signature": "Es8CCkYICxIM..."
    },
    {
      "type": "tool_use",
      "id": "toolu_01A09q90qw90lq917835lq9",
      "name": "read_file",
      "input": { "path": "episode12.txt" }
    }
  ]
}
```

The app displays the second block and skips the empty one. Claude Sonnet 5.5 also accepts `type: "between_tools"`, which needs no beta and produces no reasoning blocks. The returned text is a summary of the note, so exact wording belongs in a tool that sends the user a message.